**Q: My assumption is that the payroll run sheet in Anthropic's Small Business plugin tries to show the owner as much payroll detail as possible. True?**

No. The payroll-prep skill designs its run sheet, the summary an owner reviews before approving payroll, around two checks made in a fixed order. First the owner looks for whether anyone's line looks wrong, and second whether the business can afford the total. Everything on the sheet has to serve one of those two checks. The skill's stated reason is that anything else is "clutter that makes the skim less careful." Full detail, such as every time-clock punch, goes in a detail tab of the XLSX run sheet for auditing.